**Reading a Skill object without the beta header**

An Agent Skill is a folder of instructions, scripts and resources that extends what Claude can do, and the Claude Skills API stores Skills and their versions. The API needs no beta header. A request that still carries `anthropic-beta: skills-2025-10-02` keeps working and receives the older beta shapes. Dropping the header, or calling `client.skills` in place of `client.beta.skills` in an SDK, switches the request to the current shapes.

Three fields read differently once the header is gone:

```python
# skill: parsed JSON from GET /v1/skills/{skill_id}

# With skills-2025-10-02
label = skill["display_title"]
newest = skill["latest_version"]
is_custom = skill["source"] == "custom"

# Without the header
label = skill["display_name"]
newest = skill["latest_version_id"]
is_custom = skill["source"]["type"] == "custom"
```

The `source` change is easy to miss. The field is now an object such as `{"type": "custom"}`, so code must read `source.type` instead of comparing `source` with a string.

Version identifiers change as well. Under the beta, a version was an epoch-microsecond string such as `"1759178010641129"`. Migrated code replaces each stored value of that kind with the version's `id` (for example `"skver_01AbCdEfGhIjKlMnOpQrStUv"`) or with `latest`. In a Messages request, a Skill reference accepts a version ID, `latest`, or, for Anthropic Skills only, the catalog version.

One kind of Skill cannot be read at all after the switch. The beta allowed deleting a Skill's only version, and a Skill left with no versions has no current version to return. `GET /v1/skills/{skill_id}` answers with a 400 error for it, and list responses leave it out until a version is uploaded. Deleting it still works.